Every Monday, Priya, the only marketing person at a gym with three branches, drafts a member email, tidies up new sign-ups and checks which corporate membership deals are moving. She asks whether one connection to Claude could cover all of these chores.

According to its listing in the Claude marketplace, the ActiveCampaign connector is offered for that range of work. The listing says users can create, edit and send email campaigns, build automations and manage their sales pipeline. It also says connecting ActiveCampaign lets them organize contacts and add tags. Set against Priya's Monday, the member email is a campaign, the sign-ups are contacts to organize and tag, and the corporate deals sit in the pipeline. She would start from the listing's "Add to Claude" link.